**When a CAD variant will not rebuild**

At the extremes of a parameter range, geometry can self-intersect and features can fail to rebuild. The claude-for-manufacturing plugin, in the anthropics/claude-plugins-official repository, expects this outcome and does not regard it as a bug, so the batch of variants keeps going after a failure. What happened is written down per variant: the reason goes in the `status_detail` field, and the row is given `status: regeneration_failed`. The document that sets this rule is the plugin's variant manifest contract, which defines what `design-space-explore` hands to `trade-study-report`.